**Q: Does Cowork need anything special turned on in Windows? We're prepping PCs for Claude Desktop on Claude for Government.**

Yes. Cowork, the agentic workspace in Claude Desktop, requires the **Virtual Machine Platform** Windows optional feature. Cowork runs its commands in the app's own virtual machine rather than with the software installed on the device. This requirement is separate from the registry values under `HKLM\SOFTWARE\Policies\Claude` that connect the app to Claude for Government, so plan for it as its own prerequisite. The Windows fleet checklist in the Claude for Government documentation covers this feature and the remaining Windows prerequisites, and explains what to do if some devices are not ready for Cowork.